The default retry policy of the Anthropic PHP SDK allows up to two retries of a Claude API request, which makes three attempts in all. It applies to certain errors only:

- connection errors
- timeouts
- 408 Request Timeout
- 409 Conflict
- 429 Too Many Requests
- 5xx server errors

This behavior is on without any configuration, and the `maxRetries` request option changes or disables it.